**What `codeSessionRetentionDays` deletes, and how soon**

`codeSessionRetentionDays`, the Claude Desktop on 3P key that sets how many idle days a Code session lasts, can begin deleting soon after the app receives the period. Pinning gives no protection: pinned sessions are removed like any other. A worktree with no changes is deleted too, and its Git-ignored files go with it. Opening a session counts as use. The key applies only in third-party mode and dates from version 1.52386.0.